# One Run of the Weekly Prep Brief, From Calendar to Finished Document

This timeline follows the `weekly-prep-brief` skill in the Common Room plugin through its four steps, for a rep whose calendar is connected.

**Step 1: the week's external meetings are gathered.** Claude is instructed to pull scheduled meetings through the `~~calendar` connector. The window is the next 7 days unless the user names a different range. A recurring internal sync is discarded at this point, as is a one-on-one with a colleague or any other internal-only meeting. A meeting stays on the list when it has attendees from outside the organization, and Claude records its company, its date and time, and the names and emails of the external attendees.

**Step 2: the list is confirmed.** The user checks the meetings before research begins.

**Step 3: each meeting is researched.** Two other skills do this work, side by side where possible. The account-research skill supplies a snapshot of the account, and the contact-research skill supplies one profile per external attendee.

**Step 4: the brief is synthesized.** Everything is compiled into a single document ordered by meeting date and time. A week overview comes first and covers three things:

- accounts showing urgent signals, such as being at risk, having a trial about to expire or offering an expansion opportunity
- meetings that call for special preparation or executive involvement
- the number of external calls, with the estimated time